Figma, when evaluating AI models, looked for one that could generate high-quality code while also understanding design intent and aesthetics. Alex Mullans, a product manager at the company, described the process in Anthropic's case study: Figma regularly evaluates various models, and Claude "consistently delivers the right combination of speed, accuracy, and understanding user intent." His remark names no specific Claude version.